Turning an idea for a medical device or a drug into a written clinical trial protocol is the job of one skill in the Life Sciences Marketplace for Claude Code, Anthropic's `anthropics/life-sciences` repository on GitHub. The workflow takes the intervention idea as its starting point and runs through separate modular steps, storing its analysis data as waypoint files along the way. That skill is named clinical-trial-protocol-skill, and after adding the marketplace a user installs it as a plugin:

```bash
/plugin marketplace add anthropics/life-sciences
/plugin install clinical-trial-protocol@life-sciences
```